A 400 error from the Claude API after upgrading to Claude 4.7 or a later model can be caused by a leftover manual thinking budget. Those models reject the extended thinking field `budget_tokens`, which Java and PHP code calls `budgetTokens` and C# and Go code calls `BudgetTokens`. Remove the field and switch the request to adaptive thinking:

```text
thinking: {type: "adaptive"}
```